A backend developer at a large company has been burned before: a security patch bumped one library, two other services that relied on it stopped working, and she spent a weekend rolling it back. When her security team proposes automated fixes, her first question is whether they will break what already works.

Kai, a cybersecurity company whose AI-native platform uses Claude as its analysis layer, designs its fixes around that worry. For findings that the platform has validated, Kai generates least-invasive auto-remediation. To produce it, Kai resolves dependencies both upstream and downstream, so that the fix would not introduce a breaking change. The condition is part of the claim: this remediation is generated for validated findings, meaning the true exposures that Kai's investigative agents have separated from noise.